Self-hosted Claude Managed Agents 0.16.x or earlier brings two session risks when it is redeployed in a rollback. On those releases, a Claude Haiku 4.5 session whose history exceeds 200,000 tokens ends permanently at its next turn, so finish any task you need from it beforehand. Sessions can also lose files when the old release starts, so copy the needed ones in advance. Recovering files afterward is possible only on Docker Compose.